A language school is opening online classes for students in Shanghai. Its developer, Lin, wants the embedded Zoom meeting to fetch its library files from the servers meant for China, and she is unsure where in her startup code that change belongs.

The zoom-meeting-sdk-web skill, part of the partner-built Zoom plugin in the anthropics/knowledge-work-plugins repository, shows how to load the Zoom Meeting SDK for Web from the China CDN. It takes one call to `ZoomMtg.setZoomJSLib` with the `jssdk.zoomus.cn` address and `'/av'` as the second argument:

```javascript
// Set before preLoadWasm()
ZoomMtg.setZoomJSLib('https://jssdk.zoomus.cn/{VERSION}/lib', '/av');
```

Order is the condition to watch. The call must be set before `preLoadWasm()`. Zoom's official React sample runs `ZoomMtg.preLoadWasm()` at module level, outside the component, so if Lin follows that layout she places the new line above it.